**The `memory_version` object**

A `memory_version` object in the Claude API (beta) describes one change to a memory. It has `type`, `id` (`memver_...`), `created_at` (RFC 3339), `memory_id` (`mem_...`), `memory_store_id` (`memstore_...`) and `operation`. Its optional fields are `content`, `content_sha256`, `content_size_bytes`, `created_by`, `path`, `redacted_at` and `redacted_by`. The six non-optional fields look like this:

```json
{
  "id": "memver_011CZkZBJq5dWxk9fVLNcPht",
  "created_at": "2026-03-15T10:00:00Z",
  "memory_id": "mem_011CZkZ9X2dpNyB6YbtxvB6e",
  "memory_store_id": "memstore_01Wf3kQ8tZxB2mVr7HcJ4aNd",
  "operation": "created",
  "type": "memory_version"
}
```